Five to ten named competitors is the required range when Claude writes about a company's rivals, and the group has to contain indirect competitors as well as direct ones. The analysis compares positioning on key dimensions and points out where the company holds an advantage and where it is vulnerable, backed by specific data and examples. Anthropic's financial-services GitHub repository states these rules as the competitive analysis quality standards for Task 1 (Company Research) of the initiating-coverage skill.